**Storing Claude Code's personal files somewhere other than `~/.claude`**

Your Claude Code settings, session history and plugins are normally kept in the `.claude` folder under your home directory, written `~/.claude`. If you would rather have them somewhere else, set `CLAUDE_CONFIG_DIR`. Claude Code then uses the location you chose for all three in place of the home-directory folder.